**Q: Planning a rollout of MCP Enterprise-Managed Authorization. Apart from the MCP client, how many products are involved, and must they come from different vendors?**

There are two further roles, and a single product can fill both. The first is the enterprise identity provider (IdP), which issues the ID-JAG (Identity Assertion JWT Authorization Grant) to the MCP client. The second is the MCP server's authorization server, which accepts that ID-JAG and returns an access token. When evaluating a product, look at each role separately: some, such as Okta and Descope, have documented support for both issuing and accepting ID-JAGs, while others, such as AuthPlane, have documented support for accepting them.